Prompt caching in the Claude API is well suited to document analysis workflows, in which a user asks Claude multiple questions about the same large document. The document is the repeated content. The initial request writes Claude's preprocessing of it to the cache, and later questions read that work back, so they run more quickly and the cached portion costs less. By default the cached content lasts 5 minutes, refreshed with each reuse.